**Tunnel certificate endpoints of the Claude Tunnels API**

The Claude Tunnels API, a research preview that may change without a deprecation period, has four endpoints for tunnel certificates. In the paths, `{tunnel_id}` identifies the tunnel and `{certificate_id}` identifies the certificate:

```text
Create   POST /v1/tunnels/{tunnel_id}/certificates
List     GET  /v1/tunnels/{tunnel_id}/certificates
Get      GET  /v1/tunnels/{tunnel_id}/certificates/{certificate_id}
Archive  POST /v1/tunnels/{tunnel_id}/certificates/{certificate_id}/archive
```

All four certificate endpoints require the `anthropic-beta: mcp-tunnels-2026-06-22` header.